Section 5.5, "Strategies for Recruitment and Retention," belongs to the NIH/FDA clinical trial protocol template included with the Clinical Trial Protocol skill in Anthropic's anthropics/healthcare GitHub repository. It asks protocol writers to identify general strategies for recruiting participants and retaining them. The full detail does not have to appear in the protocol itself: Section 5.5 may refer to a separate detailed recruitment and retention plan in the manual of procedures (MOP), and plans for individual sites could be included in a site-specific standard operating procedure (SOP).